Omar's Claude Code mod records analytics events through a neighbouring mod, and in his test he wants to answer those calls himself. He is unsure whether that needs a special mechanism, and what type the event will have.

No special mechanism is needed. A mod is a plugin built on a hooks module, and a noun is a member of `$`, such as `$.telemetry`. Once the test has seated a provider (an inline plugin whose `engine.create` hook adds the noun), it answers the noun's calls the way it answers the engine's:

```ts
on('telemetry.log', ($, e) => ({ value: undefined }))
```

This hook runs above the provider's own method. Its `e` is typed by the engine's event where `claude-code.d.ts` declares one, as it does for `telemetry.log`. Otherwise `e` is typed by the noun contract, the providing mod's `types/index.d.ts`.